**If I switch `ant` profiles in the shell where I exported my Claude admin token, which credential gets sent, and how long does it last?**

The exported token wins. With `ANTHROPIC_AUTH_TOKEN` exported and `ANTHROPIC_API_KEY` unset, the SDK and the `ant` CLI send that token on every call from the shell, whatever profile is active.

It is short-lived, and nothing renews the value in the variable. When Admin API requests begin returning 401, rerun the export first, which gets a new token if the old one has expired:

```bash
export ANTHROPIC_AUTH_TOKEN=$(ant auth print-credentials \
  --profile admin --access-token)
```

Should the 401 responses continue, sign in again with the same `ant auth login` command you used originally, then run the export once more.